**Q: I do most of my work on a remote server through SSH sessions in Claude Desktop's Code tab. Can I jump to my own editor, and is there a terminal?**

Both arrived for SSH sessions within a week of each other. Claude Desktop v1.15962.0 (2026-06-25) added "Open in VS Code", "Open in Cursor", and similar actions in SSH sessions, placing them in the file panel, file tree, plan panel, titlebar, and sidebar. Then v1.17377.1 (2026-06-30) added an integrated terminal pane for SSH sessions, along with inline image previews in the transcript. You need v1.15962.0 or later for the editor actions and v1.17377.1 or later for the terminal pane and image previews.